**Q: A few of the variants in my parameter sweep failed to rebuild. My understanding is that design-space-explore leaves those rows in the manifest on purpose. Is that right?**

Yes. The `design-space-explore` skill in the Claude for Manufacturing plugin keeps every failed or skipped variant in its variant manifest, the one-row-per-variant record it hands to the `trade-study-report` skill, and never drops one. Each row carries a status along with its ID and parameter values. The skill's reasoning is that a dropped row is indistinguishable from a variant nobody considered. If failed or skipped rows were removed, the trade study would report a design space, meaning the range of possible designs, narrower than the one actually explored.